Cache read tokens in Claude prompt caching, meaning input tokens served from an already cached prefix, have a price that varies by model. The standard multiplier is 0.1 times the base input token price. Claude Opus 5.6, Claude Opus 5.5, Claude Sonnet 5.6 and Claude Sonnet 5.5 use 0.05x. Claude Fable 5.2, Claude Mythos 5.2, Claude Fable 5.1 and Claude Mythos 5.1 use 0.025x. No single read multiplier holds across every Claude model.